An operations lead at a shipping firm has a nine-step monthly reconciliation that only two veteran employees fully understand. He is weighing whether to pay engineers to build a custom agent for it. Anthropic's November 19, 2025 guide to creating Skills, which are custom instructions for Claude kept in a SKILL.md file, describes another route. It says the power of skills lies in encoding institutional knowledge, standardizing outputs, and handling complex multi-step workflows that would otherwise require repeated explanation or investment in a custom agent.

All three points apply to him: the veterans' knowledge, a consistent monthly result, and a long sequence of steps. He can write the skill manually or use Anthropic's skill creator template. The guide recommends building the SKILL.md file with the template and tailoring it from there, because that is the easier path.